**`cma-server files audit`, `_upgraded`, and paused schedules**

`cma-server files audit` lists the files whose contents are gone after a self-hosted Claude Managed Agents database restore, and it applies if you use the Files API. Two other items remain at that stage. The database whose name ends in `_upgraded` still contains what clients wrote after the backup, and you drop it once that data is no longer needed. Scheduled deployments that you paused go back to their creators, who unpause the ones they still want.